**What the MCP community asked for in out-of-band interactions**

Collecting credentials without the client seeing them, authorizing with external services separately from MCP authorization, supporting payment and subscription flows, and drawing clear security boundaries and trust models: these four needs came out of Model Context Protocol community feedback, in discussions #475, #234 and #284 and the #auth-wg working group on Discord. The proposal that incorporated this feedback is SEP-1036, created 2025-07-22 and since finalized. It defines URL mode elicitation, which moves sensitive interactions to the user's browser. Changes after finalization are not reflected in it.